**Q: Before I give up home screen space for it, what is actually on the Claude widget for Android?**

The Claude Android widget has three quick-access buttons:

- **Chat:** the primary button, shown with Claude's spark icon, begins a new conversation.
- **Camera:** this one lets you capture images and share them with Claude.
- **Microphone:** this one is for voice dictation, so you can speak your message.

All three open a new chat; the camera and microphone buttons also launch the camera or dictation as the chat starts. Interactions begun from any of them count toward your usage limit. You need Android 8.0 Oreo or above to use the widget, and you can resize it by dragging its edges.